**Vertex AI credentials and cross-session message display in Claude Code 2.1.228**

Vertex AI credential handling was improved in Claude Code 2.1.228: expired or missing Google Cloud credentials now fail within seconds, where they used to be retried for minutes. The release also changed how cross-session messages, which Claude Code sessions send to each other, are displayed. The sender and the body appear inline instead of as a collapsed line.